Finding out when a skill was created or last changed is possible from Terraform with the Anthropic provider, which is in public beta. Both times are ISO 8601 timestamps, held in `created_at` and `updated_at` respectively. They sit beside four other read-only attributes, `id`, `display_name`, `latest_version_id` and `source`, on every object in the `items` list of the `anthropic_beta_skills` data source.

```hcl
data "anthropic_beta_skills" "listing" {}

output "last_updated" {
  value = { for s in data.anthropic_beta_skills.listing.items : s.id => s.updated_at }
}
```